**Q: I'm the admin for our company's Claude Code rollout. I figured committing `availableModels` to each repo's `.claude/settings.json` is how you enforce a model allowlist. Right?**

The key is accepted there, since `availableModels` can go in any settings file: user, project, local or managed. To enforce the list for an organization, however, deploy it in managed settings, the configuration your organization distributes. When the list is set in managed settings, Claude Code applies it to the `/model` command, the `--model` flag and the `model` key in a developer's own files.

```json
{
  "availableModels": ["sonnet", "haiku"]
}
```

With the default prefix matching, the Default option can still resolve to a model outside the list, and `enforceAvailableModels` is the setting that restricts it too.